**On-call runbook: a long-running research agent on Claude Fable 5.2**

*Service.* The agent calls the Claude Messages API with Claude Fable 5.2 (`claude-fable-5-2`), the step up from Claude Opus 5.6 for the hardest long-running agentic and research tasks. Fable 5.2 costs 2x Opus 5.6 pricing. The agent uses tools and keeps conversations in message threads, a beta feature in which the API holds the conversation so that later requests send only new messages.

*Alert: 400 errors as soon as the agent runs in a new environment.* Look at data retention. Fable 5.2 requires 30-day retention unless the organization qualifies to use it with zero data retention (ZDR), and Opus 5.6 has the same requirement. The Claude API returns a 400 error for a configuration that falls short. Organizations with a ZDR arrangement or on a cloud platform should read the model-specific data retention requirements before calling either model.

*Alert: 400 errors partway through a conversation.* Compare the request with the earlier ones. Once a request has been sent, its `system`, `tools` and messages should remain as they were until the conversation ends. If they change, returning `thinking` blocks to a model with preserved thinking can produce a 400 error. Confirm as well that `thinking` and `tool_use` blocks go back during tool use exactly as they arrived.

*Alert: 404 errors with `error.details.error_code` set to `thread_not_found`.* Send the full conversation from the agent's own copy and start a new thread. Plan for a thread to expire 5 minutes after the last response that the API stored, so a slow tool call can outlast it. The API deletes every thread no more than 1 hour after its last use.